**Mac setup is done. Excel is running, but I don't see the Claude add-in under Safari's Develop menu. Isn't having the app open enough?**

It isn't. The debug command in Anthropic's claude-for-msft-365-install plugin notes that the task pane itself has to be open, not just the Office app, before the Claude Office add-in appears under Safari's Develop menu. Once the pane is open, there are two ways to attach Safari Web Inspector. You can right-click inside the task pane and choose **Inspect Element**. Or you can go to Safari → Develop → your machine name and find the add-in host in the list. In production that host is `pivot.claude.ai`; otherwise it is the domain you configured.